All secrets that a self-hosted Claude Managed Agents server creates in a secret manager begin with a string you choose, and each manager restricts how that string ends. `cma/` suits `hashicorp_vault` and `aws_secrets_manager`, which need a trailing slash. `azure_key_vault` needs a trailing hyphen, as in `cma-`. `gcp_secret_manager` takes a hyphen or an underscore, so `cma-` and `cma_` both fit. The string goes in `secret_store.prefix`, whose environment variable is `CMA_SECRET_STORE__PREFIX`. You must supply it alongside `secret_store.type`.